**About to mint an Enterprise Admin API key for a bot whose only job is sending Claude Enterprise invitations. What's the minimum set of permissions?**

That depends on the role your bot puts on the invite. Every call to `POST /v1/organizations/invites` needs the `write:members` scope on the Enterprise Admin API key. When `role` is `managed`, the key must also carry `write:rbac_groups`.

- `role` is `user`, no groups assigned: `write:members` is enough.
- `role` is `managed`: `write:members` and `write:rbac_groups`.

One more case pulls in the second scope: a non-empty `rbac_group_ids` list, which assigns groups on acceptance, requires `write:rbac_groups` too. A bot that only sends plain `user` invites can run with the single scope.